**Q: All of our group's research lives in Google Drive. Do I really have to download each file and upload it to Claude again just to get help with our presentation?**

You don't. Enable the Google Drive integration in Claude.ai, and Claude can pull relevant files without manual uploads. For a research presentation, the materials Claude needs are the paper, any research data files and the assignment rubric, so those are the files worth pointing it to. For anything that isn't in Drive, manual upload is still available: click the (+) button in the chat bar to browse your files, or drag and drop them into the chat box area.